Hashing the request body was the trick that a developer at a pet food manufacturer planned for spotting repeats. Her service reviews staff requests to Claude and posts a team chat notice for each one that it blocks, and she wants a resent delivery never to produce a second notice.

Her service is an AI security server for Inference hooks, the Claude Enterprise-only feature in which Anthropic sends a signed `POST` to a company's endpoint and receives an allow or deny verdict. The protocol already provides an idempotency key: the `webhook-id` request header. Each delivery has its own unique value. Anthropic retries exactly once, after 100ms and only when the connection attempt fails, and that retry carries the original `webhook-id`.

She can drop the hash, read the header, and post a notice only for a value that she hasn't processed before.